Reaching investors and enterprise buyers as well as individual new users takes a brand voice and a story, on top of newly established systems and processes. The team doing this work can be small and still effective, and the AI infrastructure that produced the product can bootstrap the effort to bring it to market. That is Anthropic's account of a legitimate go-to-market (GTM) function at the Scale stage, given in "The Founder's Playbook: Building an AI-Native Startup."